A legacy artifact is a Claude artifact made in a chat before September 16, 2026. Legacy artifacts don't appear in the artifact list of a Claude data export, and neither do deleted artifacts. The text of a legacy artifact is usually in its chat, so the conversation where it was made is the place to look.